**What does "Not copied to your storage" do on the Data retention page, and why doesn't my teammate's page have it?**

On Claude Platform, it's a choice under **Safety Case and Transcript storage** for a workspace that uses Enterprise Frontier Safeguards (EFS, in beta). Selecting **Not copied to your storage** lets you save only the **Sealed Safety Data storage** setting, which points the workspace's Sealed Safety Data at a bucket in your own cloud account. It's useful when Anthropic refuses the bucket for Transcripts and Safety Cases, because that refusal stops the whole save.

The page doesn't always offer the choice. If your teammate needs to save only **Sealed Safety Data storage** and it's missing, they should contact your Anthropic account team.